**Who can actually be granted `org:admin`?**

*I'm a regular developer on our Claude org and assumed anyone could request that scope for their own workspace.*

Neither part of that holds. Anthropic grants the `org:admin` OAuth scope only to users and service accounts with the admin role, and the scope reaches the whole organization. Every Workload Identity Federation (WIF) request to the Claude Admin API needs a bearer token with that scope, and these endpoints ignore any workspace binding.

How the token was obtained also matters. One that comes from your own login acts as a user. One obtained through federation acts as a service account, and it cannot perform every WIF management operation.